**We already run everything in containers and have our own CI runners. I assumed Claude Code only worked in Anthropic's dev container setup. Do we need to adopt that?**

No. Claude Code runs in any Docker or OCI container image, and you bring your own network policies, mounted volumes, and seccomp profiles. For organizations that already have container infrastructure or CI runners, a custom container like this is the most common route to isolation.

A container of your own places the entire Claude Code process inside the boundary, so file tools, MCP servers, and hooks are restricted along with shell commands. Setup effort is medium to high, compared with medium for an editor-managed dev container.